A cleaned dataset that Claude saves in its sandbox on Monday can still be used by a request sent the following week. Sandboxes of this kind last for 30 days and may serve more than one request. The application reads the ID from the earlier Claude API response, found at `container.id`, and sends it with the later call. What is being reused is the container that the code execution tool created.